**Sending a generated request body to the Claude API from the shell**

Say a script, `gen.py`, prints the JSON or YAML for a request, and you want the `ant` CLI to send it. Two things must hold: the output has to be complete before `ant` starts, since `ant` gives stdin no more than 10 ms, and a failed script should not trigger a request. Capturing the output in a variable covers the first, and chaining with `&&` covers the second. In bash or zsh, a here-string delivers the variable:

```sh
body=$(python3 gen.py) && ant ... <<<"$body"
```